**Briefing: vertical layout in TRES Transaction Story diagrams**

The TRES Finance plugin for Claude Code has a skill, `tres-tx-story`, that shows a blockchain transaction as an inline SVG inside an HTML widget, rendered through the `show_widget` (Visualizer) tool. Before any SVG element is written, Claude works through a checklist that covers label strings, then arrow count and height, then arrow Y positions. This briefing deals with the last two items.

**Direction decides the side.** Each token movement carries a `balanceFactor`, which is `-1` for an outflow and `1` for an inflow. Outflow arrows run from wallet to contract and occupy the left half of the diagram. Inflow arrows run from contract to wallet and occupy the right half.

**The count decides the height.** `N` is the number of non-gas arrows, outflows and inflows together, and each one takes a 34px row.

```
node_centre_y = 50 + (N × 34) / 2
SVG height    = node_centre_y + node_radius + 80
First arrow y = node_centre_y - ((N-1) × 34) / 2
```

The 80px covers the gas arrow, its label and padding. That arrow hangs 60px below the bottom of the left wallet circle. The height may never be less than 230px.

**An illustration.** With four non-gas arrows the node centre is at 118. Using the wallet circles' radius of 46, the height is 244px. The first arrow sits at y = 67 and the others follow at 101, 135 and 169.

**One special case.** When a transaction has exactly one inflow and multiple outflows, the inflow arrow is centred at `node_centre_y`.